**Microsoft Teams in Claude**

Microsoft Teams connects to Claude through the Microsoft 365 connector, which Anthropic announced on October 16, 2025. Three kinds of Teams content are searchable by Claude: chat conversations, channel discussions and meeting summaries. Anthropic says that searching this content lets Claude surface decisions, track project updates and help a user understand what their team has been discussing.